A daily report showing output with no availability figure, and an explanation of why, is what `daily-production-report` produces when the plant's shift pattern and day boundary are not configured. The same gap stops `root-cause-capa` from running its shift-clustering check, and the skill leaves unresolved which day a cross-midnight event belongs to instead of guessing. Both skills also decline to correlate data from different systems, reporting the alignment gap, when the timezone and skew table known as source clocks is absent from the Claude for Manufacturing profile.